**Q: Daloopa vs. Kensho in Claude. Same data, different name?**

No, they cover different ground. Both are integrations that give Claude access to financial data, and each one provides its own type. Daloopa focuses on SEC filings and company fundamentals. Kensho offers comprehensive S&P Global market data along with business relationships.

So if your question depends on fundamentals or on what a company reported in its SEC filings, Daloopa is the integration that matches. When you need S&P Global market data or information on business relationships, Kensho is the one to name. Knowing which integration holds which kind of data keeps you from wasting time requesting something that isn't accessible.